**Can I leave `"drop_block"` on forever?**

*It silenced our "bound to a different conversation" 400s from Claude Fable 5.1 on the Claude API, so I'm tempted to make it a permanent default and move on. Reasonable?*

Not if it's masking a change that your code continues to make. Setting `thinking.block_binding.prefix_mismatch_behavior` to `"drop_block"` (beta header `anthropic-beta: thinking-binding-controls-2026-08-01`) discards thinking blocks that fail the preserved-thinking prefix check, and it suits two situations. The first is keeping existing conversations alive while they contain a change you're in the middle of fixing. The second is a drop you planned, for example after inserting your own summary.

For a recurring change, make the code append-only instead. You can stop sending the setting when the invalid blocks have left the conversation history.